The customer-managed encryption key (CMEK) of a Claude Enterprise organization extends beyond chat. It covers Claude Code on the CLI, including message content; Cowork in Claude Desktop; Office agents, including Claude for Outlook; Claude in Chrome; and Claude Science, which is in beta. In the unified Claude experience, which brings chat and Cowork together, the key encrypts each scheduled task's name and instructions and the content of its runs.